An IDE plugin author, Kofi, wants his plugin to refresh its prompt menu and reload two specific files when they change on the server. He has no use for news about tools.

The `notifications` filter of the `subscriptions/listen` request in the Model Context Protocol (MCP), version 2026-07-28, covers this. It has four fields:

| Field | Type | Notification received |
| - | - | - |
| `toolsListChanged` | `boolean` | `notifications/tools/list_changed` |
| `promptsListChanged` | `boolean` | `notifications/prompts/list_changed` |
| `resourcesListChanged` | `boolean` | `notifications/resources/list_changed` |
| `resourceSubscriptions` | `string[]` | `notifications/resources/updated` for the listed resource URIs |

Every field is optional, and leaving one out means not subscribing to that notification type. Kofi sets `promptsListChanged` to `true`, puts his two file URIs in `resourceSubscriptions`, and omits `toolsListChanged` and `resourcesListChanged`.